"It runs on every model, so the retention status must be the same for every model," says one volunteer on an astronomy club's observing-log project. The log assistant keeps telescope settings and target lists between nights, and the volunteers are still choosing between `claude-opus-5` and `claude-sonnet-5`.

Availability and data handling are separate questions for the Claude memory tool, the feature that lets Claude save files under `/memories` and read them in later conversations. Every Claude model can use it through the Messages API. Its eligibility for zero data retention, however, carries restrictions that apply to Covered Models. Anyone who plans to rely on zero data retention with this tool should first check whether the chosen model is a Covered Model, and check again when swapping models. The status concerns `/v1/messages` with the `memory` tool; the files themselves stay in client-side storage, where the developer controls retention.